**If an email address was guessed from a company's usual format, the worst that happens is a bounce, right? Why does lead-finder bother flagging it?**

The risk is larger than a bounce, according to the output template of the lead-finder skill in Anthropic's Small Business plugin. It says that sending to inferred addresses at volume is how a domain gets flagged as spam. An inferred address is one constructed from a pattern, such as a standard email format, and not taken from a source that confirms it. The template adds that the damage lasts months and also hits the owner's real customer email. Contacts are therefore marked "inferred" so the outreach step can treat them differently.